# How to prepare for adding user profiles to a Claude API integration

A user profile is a record on Claude Platform that represents one of your end customers; its `uprof_` ID goes on each request you make for that customer. Work through these steps before changing any code.

**1. Check whether a cloud platform is involved.** If you use Claude through one, it decides which organization your user profiles live in and how you pass their IDs. Learn its arrangement before creating any user profile.

**2. Identify the organization.** User profiles are created in the organization that serves your end customers. Your own usage needs no user profile. Whether it needs a separate organization is a question for your account team, or for Anthropic support if you have no account team.

**3. Get two kinds of credentials ready.**

| Task | Credential |
| --- | --- |
| Create and manage user profiles | An access token for that organization with the `workspace:developer` scope (Workload Identity Federation is one way to get it), with the developer role or higher. No Admin API key is needed. |
| Send user profile IDs | Any credential from that organization that can call the Messages API |

**4. Write the code, or have Claude Code write it.** The Claude API skill that ships with Claude Code includes a subcommand for this job. Run `claude update`, open Claude Code in the repository that builds your requests, and enter:

```text
/claude-api user-profiles
```

The subcommand presents a plan and edits your code once you approve it. It also asks before it sends API requests to test the changes.

**5. Review and switch on.** Have an engineer review the new code. It sends no IDs until you enable the setting that the subcommand names in its final report.